**Missing scope or change still in transit?**

Suppose a Linked billing app (beta) has just had **Offline access** turned on in the Claude Console, and its next pushed authorization request, asking for `billing:attribution offline_access`, is turned away. Scope changes need a few minutes to arrive at `auth.claude.com`, which refuses requests sent in that gap, so pausing and resending resolves it. The other cause to check is the app's configuration. Asking for any scope that the app hasn't been given produces the error `invalid_scope`.